Claude Sonnet 5.6 counts its thinking against `max_tokens`, the request's output limit, and it can hit that limit before writing an answer. The risk is greatest at `max` effort. Two remedies exist. One is to choose a lower effort level through `output_config.effort`. The other is to increase `max_tokens`, which can go up to 128,000 tokens on this model. When the limit is set to a large value, stream the response.